**Q: My website is out of date. If the onboarding summary gets something wrong and I correct it, has the setup basically failed?**

Not at all. The smb-onboard skill in Anthropic's Small Business plugin tells Claude, in its website-research reference, to treat a correction from the owner as expected and not as a failure. The reasoning given is that sites go stale. Claude shows its draft summary of the website instead of silently storing it precisely so that an owner can catch one wrong detail in ten seconds. Pointing out an outdated detail is the step working as designed.